**Honest question: is the MCP authorization interest group just a chat room, or does it actually produce anything?**

It has concrete outputs, namely the drafts and demos that pass through it. The Model Context Protocol (MCP) Authorization Interest Group counts these as its deliverables:

- authorization SEPs and ext-auth (authorization extension) specifications with the group's feedback recorded
- reference implementations and conformance scenarios
- interoperability and deployment reports
- published meeting notes

Success is judged in two ways. Authorization proposals should arrive at Core Maintainer review with cross-topic feedback already worked in, and extensions that have shipped should gather independent implementations that interoperate with one another.